On his Mac, Jonas has Claude Code run an export script inside the sandbox. He set up the output folder so that commands can write to it but can't read it. After updating, moving a file in that folder fails, removing an empty directory fails, and a tool that saves by renaming a file fails too.

This matches a change in Claude Code 2.1.361 (January 6, 2027). The release changed the macOS sandbox so that `mv`, `rmdir` and saves by rename fail in a writable folder that is denied for reading. Write access alone no longer covers those operations there.

To allow them again, Jonas adds the output folder to the `sandbox.filesystem.allowRead` setting. The change was reported for the macOS sandbox specifically.